Error logs cannot reveal that Claude's prompt cache has stopped hitting. A Claude API request that misses the cache still succeeds, and nothing announces the miss, so the application behaves normally while costing more. This quiet form of failure is the most expensive caching problem in production. The sole reliable evidence lives in the `usage` object of each response, where `cache_read_input_tokens`, `cache_creation_input_tokens` and `input_tokens` report cached reads, cache writes and full-price tokens.